Background work in a Claude Desktop task can end when the next message restarts Claude Code before continuing. In third-party (3P) deployments, that restart became the usual behavior for open chats, tasks and local Code sessions with v18.19841.1 on 2026-12-01. Plugin changes trigger it, with Code sessions affected by them on macOS only. The other triggers are edits to Desktop's configuration, Claude Code's managed settings and `managed-mcp.json`.